`citations.enabled` belongs on every `search_result` block (a block of citable developer content) that a tool returns in Claude's Managed Agents, and its value should be `true`. Managed Agents accepts these blocks only inside tool results. One limitation applies even with the setting on: `agent.message` events do not include citations.

```json
{
  "type": "search_result",
  "source": "https://docs.company.com/troubleshooting",
  "title": "Troubleshooting Guide",
  "content": [{"type": "text", "text": "Network latency can cause timeout errors."}],
  "citations": {"enabled": true}
}
```